**Finding when a Team or Enterprise subscription began**

To see when a new Team or Enterprise subscription was created and how many seats were bought, query Anthropic's Compliance API at `GET /v1/compliance/activities` and look for the activity that marks a new subscription. The number of purchased seats appears in `seat_count`, the kind of plan (such as team or enterprise) in `plan_type`, and the billing interval in `billing_interval`. Any of these may be absent or null. The activity type to pass in the `activity_types[]` filter is `subscription_started`.